Two routine needs come up while an M&A closing checklist is live: recording progress on one item, and seeing what stands between the deal and closing. One command covers both in the corporate-legal plugin of Anthropic's claude-for-legal repository. Called with an item ID and a status update, `/corporate-legal:closing-checklist` enters Mode 3 and updates that item:

```
/corporate-legal:closing-checklist
CP-002: Acme responded, consent form attached, needs countersignature
```

Called without an update, the closing-checklist skill falls to Mode 4, its report of blocking items, critical path and days to close.